**Q: I wrote a feature with Claude Code five weeks ago, but the PR only merged yesterday. Will our Enterprise dashboard credit it?**

Not from those sessions. PR attribution, the part of Claude Code's contribution metrics that matches merged pull requests to Claude Code sessions, uses a fixed time window. A session counts toward a PR only if it falls between 21 days before the merge date and 2 days after it. Work from five weeks before the merge is outside that range, so those sessions are ignored for this PR. Any sessions that edited the same files during the last 21 days can still count.

Contribution metrics are a public beta for Claude for Teams and Claude for Enterprise plans, for repositories on github.com.